After upgrading from Anthropic Go SDK v1 to v2, a Claude API client may pick up custom header and webhook signing key settings that it previously skipped. Version 1 ignored these settings whenever the environment or an on-disk profile supplied a credential. Version 2 drops that condition, so any client from `anthropic.NewClient` honors `ANTHROPIC_CUSTOM_HEADERS` and `ANTHROPIC_WEBHOOK_SIGNING_KEY`.